Germany is where the MCP server behind the Zeeg plugin is hosted, according to the plugin's Claude marketplace listing. That server is the Zeeg MCP server, reached at `api.zeeg.me`. It is what Claude connects to when a user works on Zeeg meetings, CRM records or voice agents through the Zeeg plugin.